Some agent work proceeds step by step and is difficult at only a few points, as when a coding agent makes a handful of real decisions across many turns. For that shape, a smaller Claude model can run the loop and call a frontier model when it needs a plan or a correction. The more often the smaller executor gets stuck, the higher the frontier bill. On the Claude Platform this arrangement is the advisor strategy.